A university lecturer is wary of automatically generated slides. In his experience the text may be correct while the finished slide looks off, and he finds out only when he pages through the deck before class. He asks whether a presentation tool working in a chat pays any attention to the finished appearance.

The Claude marketplace listing for Beautiful.ai MCP, the Beautiful.ai connector that builds and edits presentations in the chat, makes a claim on this point: "It checks how each slide renders and fixes what looks wrong." Rendering means how the slide actually comes out when displayed. By the listing's account, the check covers each slide, and the connector goes on to correct the problems that it sees. For the lecturer, that means a visual check is described as part of the connector's own work on his lecture deck.